# Design note: three kinds of types in the Python Agent SDK

Configuration and permission types in the Python Agent SDK come as dataclasses, `TypedDict` classes and literals. The kind determines how code builds and reads a value.

**Dataclasses.** `PermissionResultDeny`, which a `can_use_tool` permission callback returns to refuse a tool call, is a dataclass whose three fields all have defaults. `behavior` defaults to `"deny"` and must keep that value. `message`, the explanation for the denial, defaults to `""`. `interrupt`, which says whether to interrupt the current execution, defaults to `False`.

`PermissionUpdate`, used for updating permissions programmatically, is a dataclass that cannot be built empty. Its `type` must be given as `"addRules"`, `"replaceRules"`, `"removeRules"`, `"setMode"`, `"addDirectories"` or `"removeDirectories"`. Its `destination`, the place where the update applies, is `None` unless set to `"userSettings"`, `"projectSettings"`, `"localSettings"` or `"session"`.

```python
deny = PermissionResultDeny(message="Not needed for this task")
update = PermissionUpdate(
    type="addDirectories",
    directories=["/workspace/shared"],
    destination="localSettings",
)
```

**`TypedDict` classes.** The `ThinkingConfig` classes for extended thinking are plain dicts at runtime. Key access such as `config["budget_tokens"]` works, while `config.budget_tokens` raises `AttributeError`. `ToolsPreset`, the configuration for using Claude Code's default tool set, belongs to this kind too:

```python
preset = {"type": "preset", "preset": "claude_code"}
```

**Literals.** `SdkBeta` is a literal type that lists SDK beta features, which are enabled through the `betas` field of `ClaudeAgentOptions`. It admits exactly one string:

```python
SdkBeta = Literal["context-1m-2025-08-07"]
```